**references/patterns.md ("Common Hook Patterns")**

The file references/patterns.md, titled "Common Hook Patterns", belongs to the hook-development skill of the plugin-dev plugin (Plugin Development Toolkit) in Anthropic's GitHub repository anthropics/claude-plugins-official. It describes its contents as common, proven patterns for implementing Claude Code hooks, to be used as starting points for typical hook use cases. Among the patterns it covers are security validation, test enforcement, context loading, notification logging, MCP (Model Context Protocol) tool monitoring, build verification, permission confirmation and code quality checks.